Drivers ask a delivery app's assistant for route notes, and when the phone is in dashboard mode the answer must be very short, for that reply alone. The backend uses the Claude Python SDK.

A turn-scoped system message does this. It is sent through `client.beta.messages.create`, appended after the user turn with `clear_at` set to `"next_user_message"`:

```python
client = anthropic.Anthropic()

response = client.beta.messages.create(
    model="claude-opus-5-6",
    max_tokens=4096,
    messages=[
        {"role": "user", "content": "Summarize the notes for my next three stops."},
        {
            "role": "system",
            "clear_at": "next_user_message",
            "content": "The phone is in dashboard mode: keep this reply under 50 words.",
        },
    ],
    betas=["mid-conversation-system-clear-at-2026-08-21"],
)
```

The `betas` argument supplies the required beta header. Claude Opus 5.6 receives the instruction on this request, and stops receiving it once a later user message exists. The beta covers the same models and platforms as other mid-conversation system messages.